What does a program learn at the moment it submits a group of Claude requests for asynchronous processing? It receives an `id` such as `msgbatch_01HkcTjaV5uDC8jWR4ZsDV8d`, a `processing_status` of `"in_progress"`, tallies in `request_counts`, and the timestamps `created_at` and `expires_at`, which are 24 hours apart in Anthropic's sample response. Three more fields are present but `null` in that sample: `ended_at`, `cancel_initiated_at` and `results_url`. All of this makes up the object whose `type` is `"message_batch"`, returned by the Message Batches API.